**dpa-review: direction comes first**

The `dpa-review` skill in Anthropic's privacy-legal plugin tells Claude to establish the direction of a Data Processing Agreement (DPA) before anything else. If the organization is the processor, meaning a customer is sending its DPA, Claude is to read the playbook's "When we are the processor" table. If the organization is the controller, meaning it is sending a DPA to a vendor or reviewing the vendor's, Claude is to read the "When we are the controller" table. An unclear direction calls for a question to the user, since "Getting this wrong inverts every recommendation."